An absolute correlation coefficient above 0.7, written |r| > 0.7, counts as strong and gets flagged for investigation. The coefficients come from a matrix computed over every pair of metric columns, alongside a check for non-linear relationships such as quadratic or logarithmic ones. Claude is also meant to flag openly that a correlation does not imply causation. These instructions make up the correlation exploration guidance of `/explore-data`, a skill in the data analyst plugin from Anthropic's knowledge-work-plugins GitHub repository.